Skills are instruction files that let Claude Cowork complete specific tasks in a repeatable way. They can encode a person's own best practices as well as a team's expertise. There are two ways to use one. A user can name the skill directly, in this form:

```
/skill-name
```

Alternatively, the user can describe the task in plain language, because Claude can recognize when a skill applies and load it.